`workspace:read:admin` is the classic Zoom OAuth scope for viewing workspace reservation information for the account, and the reference in the partner-built Zoom plugin for Claude lists 14 APIs under it. Eight of them do not appear under `workspace:read`: Get a user's workspace's reservations, Get Workspace Calendar Free/Busy Event, Get a workspace, Get a workspace QR code, Get a workspace asset, Get all workspace assets, List released workspaces by timeout, and List workspace reservation questionnaires.